**Q: I've got a board resolution and a shareholder vote coming out of diligence. I take it the handoff format for the closing-checklist skill can hold those, and isn't only for third-party consents?**

Correct. The handoff schema of the closing-checklist skill in Anthropic's corporate-legal plugin (claude-for-legal repository), which upstream skills use to pass items to the checklist, is built to cover the full range of pre-closing actions. Beyond its required fields it has three groups:

- Consent / third-party action fields: `counterparty`, `guarantor`, `conditions`, `notice_deadline`.
- Corporate action fields: `approval_body`, `approval_threshold`, `statutory_or_charter_source`.
- Timing fields: `estimated_time_to_complete`, `must_occur_before`.

Your resolution and vote belong in the corporate action group, where `approval_body` lists Shareholders, Board, Committee or Regulator. For timing, `must_occur_before` offers examples such as closing, signing or the end of a hiatus period.